`limit` is the optional numeric query parameter that sets the page size of the beta Claude Tag List Slack Channels endpoint in the Claude API. It accepts values from 1 to 100, and a request without it uses the default of 20 items per page. The endpoint ignores `limit` when `slack_channel_id` is passed to look up a single channel.

```bash
curl -G https://api.anthropic.com/v1/organizations/claude_tag/slack_channels \
    -H 'anthropic-version: 2026-10-21' \
    -H 'anthropic-beta: experimental-claude-tag-2026-10-21' \
    -H "Authorization: Bearer $ANTHROPIC_API_KEY" \
    -d 'slack_workspace_id=T0123ABCD' \
    -d 'limit=100'
```